Sorting trial configurations by price, the builder of a network-outage diagnosis agent spots a mid-size Claude tier at medium effort that undercuts the current choice. Price alone does not qualify it. In the model × effort walk, a cell (one tier at one effort) must cost less than the incumbent, the cheapest passing cell so far, and must also clear the pre-registered quality floor. In a measured frontier-hard migration, the mid tier's medium-effort cell came in under the incumbent's cost and failed badly. The replayed walk stops at that point and prunes the mid tier's high-effort cell without running it, while the real program paid to learn that it was priced above the incumbent. The builder should test the cheaper cell against the floor and defer any cell projected above the incumbent's cost.